**Stopping deliveries to a destination on Claude Platform on AWS**

Suppose an organization on Claude Platform on AWS wants to stop sending spans to an OpenTelemetry endpoint. An empty `{}` body isn't enough, because at least one field is required, so this curl request sets `state`:

```bash
curl https://aws-external-anthropic.$AWS_REGION.api.aws/v1/organizations/telemetry_destinations/$DESTINATION_ID \
    -H 'Content-Type: application/json' \
    -H 'anthropic-version: 2026-10-21' \
    --aws-sigv4 "aws:amz:$AWS_REGION:aws-external-anthropic" \
    --user "$AWS_ACCESS_KEY_ID:$AWS_SECRET_ACCESS_KEY" \
    -H "x-amz-security-token: $AWS_SESSION_TOKEN" \
    -H "anthropic-workspace-id: $ANTHROPIC_AWS_WORKSPACE_ID" \
    -d '{"state": {"type": "disabled"}}'
```

Spans produced while the destination is disabled aren't delivered later. The operation behind this call is the beta Update a Telemetry Destination.